The failure table in the custom-connector skill of Anthropic's Claude for Manufacturing plugin lists failure modes by connector tier, the skill's numbered categories of connector. Tiers 1, 2 and 3 share two modes. One is token expiry, for which Claude should name the renewal path. The other is a vendor API version change, which arrives with no warning and means the surface needs re-testing. Tier 3 has an additional mode: rate limits, which get hit under real load rather than in testing.